To build a practice profile for counsel at a listed company, Claude asks how that company handles disclosure, insiders and earnings. It asks whether there is a formal disclosure committee, whether members include the CFO, CAO, IR or Legal, and whether meetings happen quarterly pre-earnings or only as needed. It also asks about §16 reporting, about the insider trading policy, and about legal's part in earnings call prep, including lead time. These four topics make up the governance questions in the Public Company module of the corporate-legal cold-start-interview skill in Anthropic's claude-for-legal repository.